The written-consent skill in Anthropic's corporate-legal plugin (anthropics/claude-for-legal) sends a board consent through outside counsel review when it covers a major one-off action, such as M&A or a financing, and the user wants it signed the same day. It explains why in these words: "Not because the plugin can't draft it — because a wrong consent on a major action is a one-way door, and the urgency pressure is exactly when mistakes happen."